Noah helps maintain anthropics/anthropic-sdk-python. A change went in outside the usual release process, and he is tempted to push the new version to the package index straight from his laptop, where he has a token set.

CONTRIBUTING.md for the Anthropic SDK for Python rules that out: "Don't publish from your own machine." The `bin/publish-pypi` script is only for the GitHub workflow, even with a `PYPI_TOKEN` set in the environment.

Normally, changes made via the automated release PR pipeline should publish to PyPI automatically. When changes aren't made through that pipeline, a manual release can be made with the `Publish PyPI` GitHub action, defined in `publish-pypi.yml`. That action requires an organization or repository secret to be set up. Noah leaves his local token alone and uses the action.